The `custom-connector` skill in Claude for Manufacturing has a rule for ambiguous system names: Claude asks the system's administrator for the product, version and hosting, and never infers them from a login URL. The skill also limits what those answers establish. Version and hosting narrow the search, but they do not by themselves prove that any rung of the access ladder, its ordered list of connection routes, actually works.